After a phone call, an event florist named Ingrid wrote "budget approved, needs quote ASAP" in a prospect's HubSpot notes. She wants that remark to count when her leads are ranked.

Anthropic's small-business plugin has a lead-triage skill whose scoring includes an urgency dimension. Urgency uses lead age, stage duration (how long the lead has sat in its stage) and notes containing "urgent / ASAP / deadline / budget approved". Ingrid's note contains two of those markers.

The keyword check works only on the text of the notes. The skill tells Claude to fetch the note bodies through HubSpot's contact → notes association, following the "Fetch note bodies" part of reference/hubspot-scoring.md. The note count alone cannot fire the check: knowing that a contact has three notes says nothing about whether any of them mentions a deadline.